**The little symbol in the tab title is gone**

Sofia, a QA engineer, is used to a small symbol at the start of her Claude Code tab titles. After moving to a new terminal, she sees titles without it and starts drafting a bug report.

This is intended Claude Code behavior when the terminal reports support for the OSC 7501 Program Status Protocol. With that protocol, the terminal itself shows whether each interactive session is working, waiting on the user, or done. Because the terminal already displays the state, Claude Code leaves out the status glyph that it puts in front of the tab title in other terminals.

Sofia should look for the terminal's own indicator, and the terminal's documentation says where it appears. Nothing has to be turned on in Claude Code, although status reporting requires Claude Code v2.1.295 or later.